**`/verify` and `/code-review` skills in Claude Code 2.1.215**

`/verify` and `/code-review` became user-invoked skills in Claude Code 2.1.215, released July 19, 2026. That version stopped Claude from running either skill on its own initiative. A user who wanted one of them had to type the matching command in the session:

```
/verify
/code-review
```